Teammates at an audiobook service vote by emoji on whether each new prompt for their Claude support chatbot "feels better" than the last. The votes disagree, and nobody can say whether the bot is ready for subscribers.

A prompt often needs testing and optimization before it is production ready. Readiness is determined by evaluating the chatbot's performance through a systematic process that combines quantitative methods with qualitative ones, so measured results and judgments of quality both count.

The starting point is the team's defined success criteria. A strong empirical evaluation built on those criteria is what allows the prompts to be optimized. It is also hard to know how well a prompt works without deploying it in a test production setting, so the audiobook team runs its evaluation against a small test application.